**Q: The Clinical Trials Connector for Claude pulls from ClinicalTrials.gov, so it only covers studies run inside the United States, right?**

No. The Clinical Trials Connector listing on claude.com describes ClinicalTrials.gov as "the NIH/NLM registry of FDA-regulated clinical studies conducted worldwide." By that description, the registry belongs to NIH/NLM and the studies in it are FDA-regulated, but the places where they are conducted span the world and are not limited to one country. That registry is the data source the connector opens to Claude.